**`list_manual_runs` vs `get_manual_run` in TestDino: what's the difference?**

One finds runs and the other examines a single run. `list_manual_runs` is the discovery tool among TestDino's manual-run tools: it finds manual execution runs by name, state, release, environment or tags. `get_manual_run` inspects one run and gives its metadata and rollup stats.

The testdino-manual-runs skill in the TestDino plugin uses them in that order. A request such as "list manual runs for a release" calls for `list_manual_runs`, and a closer look at one run, say `RUN-12`, calls for `get_manual_run`. To see the individual test cases in a run, the skill points to a third tool, `list_run_test_cases`.